A physics teacher who codes on weekends is writing a lesson-prep script. She wants to type a topic, have current articles located, and get the best one read closely, all from a single request.

The Messages API does this when the web search tool and the web fetch tool are both listed in `tools`. In the Python SDK:

```python
client = anthropic.Anthropic()

response = client.messages.create(
    model="claude-opus-5-6",
    max_tokens=4096,
    messages=[
        {
            "role": "user",
            "content": "Find recent articles about quantum computing and analyze the most relevant one in detail",
        }
    ],
    tools=[
        {"type": "web_search_20250305", "name": "web_search", "max_uses": 3},
        {
            "type": "web_fetch_20250910",
            "name": "web_fetch",
            "max_uses": 5,
            "citations": {"enabled": True},
        },
    ],
)
print(response)
```

Each tool has its own `max_uses` cap: 3 for search and 5 for fetch. Citations are enabled on the fetch definition. `web_fetch_20250910` is the basic fetch version, without dynamic filtering.